Six TestDino tools handle manual QA cases and suites for the TestDino plugin. Two of them concern suites: `list_manual_test_suites` and `create_manual_test_suite`. The other four concern individual cases: `list_manual_test_cases`, `get_manual_test_case`, `create_manual_test_case`, and `update_manual_test_case`. All six are named in the description of one skill in the anthropics/claude-plugins-community repository, testdino-manual-tests.